Serving a custom tool, in Claude Managed Agents (beta) with self-hosted workers, means that some worker or client handles calls to that tool and supplies their results. A custom tool call is answered only when such a worker or client exists. Without one, the call never returns, and the session stays `idle` with `requires_action` as its stop reason. A call awaiting your tool confirmation produces that same state.